**Why DoD tenants must name their cloud explicitly**

DoD and GCC High tenants use the same authority host, the value from which Claude for Outlook detects some clouds at sign-in. For that reason a DoD deployment always has to state its cloud in the manifest. The administrator appends this suffix to every URL beginning with `https://pivot.claude.ai/?m=`, filling in the client ID of the organization's own Entra app:

```
&amp;graph_client_id=YOUR_CLIENT_ID&amp;graph_cloud=us-gov-dod
```

The mandatory piece for DoD is the final one, `graph_cloud=us-gov-dod`.